While reviewing a rotation's numbers, a site reliability lead wonders whether the alert that opened Tuesday's outage should appear in the outage write-up, in the table of alerts, or in both. The handoff report template of the `oncall-handoff` skill, from the claude-tag-oncall plugin in anthropics/claude-tag-plugins, settles it with the rule "One home per item." An alert that belongs to an incident is counted under that incident and is not counted a second time in the alerts table. In the template, only a high-urgency page or a formal declaration qualifies something for the Incidents section. The table under "Alerts and pages" lists the monitors behind most of the fires, followed by one aggregate line for the remainder. If Tuesday's alert belongs to a qualifying incident, the lead finds it in that incident's block.